The Bedrock-specific package or module of the Anthropic client SDK is what adds support for Claude in Amazon Bedrock, which serves the Messages API on the `bedrock-mantle` endpoint. Its name and install command differ by language. The four commands below cover Python, TypeScript, C#, and Go, in that order.

```bash
# Python
pip install -U "anthropic[bedrock]"
# TypeScript
npm install @anthropic-ai/bedrock-sdk
# C#
dotnet add package Anthropic.Bedrock
# Go
go get github.com/anthropics/anthropic-sdk-go/v2/bedrock
```